An operations manager for a software help desk is writing guidance for agents who browse a web page together with customers. Agents keep asking how long they can wait for someone, and how long a customer has to come back after reloading the page.

The `zoom-cobrowse-sdk` skill in the partner-built Zoom plugin (anthropics/knowledge-work-plugins) gives three timeout rules for a Zoom Cobrowse SDK session. First, when an agent has waited 3 minutes for the customer, the session ends automatically. Second, after a page refresh the session has 2 minutes to reconnect, and it ends if it is not reconnected in that time. Third, reconnection is attempted 2 times at most, and the session ends after 2 failed attempts.

His guidance lists those numbers directly: 3 minutes of agent waiting, a 2-minute refresh window, and 2 reconnection attempts.